**Which Bash allow rules does Claude Code flag for an early wildcard?**

In the permission rule `Bash(git -C * status *)`, the first `*` comes before `status`, the word that decides which git command runs. `Bash(git * main)` likewise has a `*` ahead of a later, deciding word. When a `Bash` allow rule shaped this way appears in a settings file, in managed settings, or in an `--allowedTools` or `--settings` flag value, Claude Code (since v2.1.246) reports it with the warning that the rule "has a wildcard before the rest of the command".